Subpoena-triage, a skill in the litigation-legal plugin of Anthropic's claude-for-legal repository, sorts each subpoena into one of five types: third-party-docs, third-party-depo, party, CID (a regulator's civil investigative demand) or grand-jury. For the first four, the workflow continues. A grand jury subpoena is treated differently: the skill tells Claude to stop, escalate according to the plugin's CLAUDE.md file, and flag the subpoena for immediate escalation to criminal counsel.